At the end of an event, Leila asks Claude to move thirty vendor emails into an archive folder in one go. Nothing moves, even though only one message carries a restricted tag.

Her company has set up sensitivity label blocking, a beta feature for Claude Enterprise plans that stops Claude from working with content that has chosen Microsoft Purview sensitivity labels. The Microsoft 365 connector refuses to reply to, forward, move, change, send, or delete an email or draft whose label is blocked or can't be determined. If an action covers a thread or several emails, a single blocked email refuses the whole action.

Leila can repeat the request without the blocked message and move that one herself. The same rule applies when she asks Claude to forward a thread that contains one blocked email.